**Briefing: the DuckDB Skills plugin for Claude Code**

DuckDB Skills is a plugin listed in the Claude plugin marketplace on claude.com, at https://claude.com/marketplace/plugins/duckdb-skills. The DuckDB Foundation made it, and it is meant for use with Claude Code. What the plugin supplies is a set of skills, each covering one kind of task, which its listing describes as "DuckDB-powered skills for Claude Code".

The marketplace listing names five capabilities, and they fall into three groups.

*Working with data.* Two skills deal with the data itself. One reads data files, and the listing claims that it covers "any data file". The other attaches DuckDB databases and runs queries against them.

*Searching.* Two more skills look things up. The first searches documentation, covering the docs for both DuckDB and DuckLake. The second searches past session logs.

*Maintaining extensions.* The remaining skill handles DuckDB extensions, and it does two jobs: installing an extension and updating one.

These descriptions come from the plugin's own marketplace entry, so they record what the listing says the DuckDB Foundation's plugin offers. In the listing's words, the full set is: "read any data file, attach and query DuckDB databases, search DuckDB/DuckLake docs, search past session logs, and install/update DuckDB extensions."

Alongside that description, the marketplace entry credits the DuckDB Foundation as the maker and links to the plugin's source.